**Q: Auditing a settings file I inherited. How can I tell whether web tools are on for this self-hosted Claude Managed Agents server?**

Look for two things. The explicit switch in the YAML settings file is:

```yaml
web_tools:
  enabled: true
```

The less obvious one is any server-wide limit: adding `web_tools.allowed_domains`, `web_tools.blocked_domains` or `web_tools.max_content_tokens` also turns on `web_search` and `web_fetch`. In both cases the change has to be applied after the file is edited.

The route makes no difference to data flow. With the tools on, search queries and fetched URLs can carry session text to the inference provider's search service and to the sites that agents fetch.